**No need to clean the history before a rollback**

"If the launch goes badly, we flip everyone back within a minute," says the release plan for a language-practice app adopting Claude Sonnet 5.6. To prepare, an engineer wrote a filter that strips Claude's saved reasoning from every chat before a switch. She worried about paying for content that the older model can't use.

The filter can be deleted. When a conversation changes models through a rollback, a router or a fallback, whether to or from Claude Sonnet 5.6, the app should keep sending the whole history in its Messages API requests. The API removes the thinking blocks (the parts of the history that hold Claude's reasoning) that the target model is unable to read, and it charges nothing for them. Keeping the blocks also matters later: Claude Sonnet 5.6 reads its own blocks again if the chat comes back to it.